**Where did `getTimeout()` and `getResource()` go in the Anthropic Java SDK?**

*After bumping to v3 the compiler can't find them. Were they deleted?*

They were renamed. Java SDK v3 strips the `get` prefix from these methods and has each return an `Optional`, where v2 gave back the value itself or `null`.

| Class | v2 | v3 |
| --- | --- | --- |
| `FoundryBackend` | `getResource()` | `resource()` |
| `RequestOptions` | `getResponseValidation()` | `responseValidation()` |
| `RequestOptions` | `getTimeout()` | `timeout()` |
| `RequestOptions` | `getFollowRedirects()` | `followRedirects()` |
| `RequestOptions` | `getFallbackState()` | `fallbackState()` |
| `RequestOptions` | `getOpenTelemetry()` | `openTelemetry()` |

Change the variable's type along with the method name:

```java
// Before
String resource = backend.getResource();

// After
Optional<String> resource = backend.resource();
```